**Q: Where is Claude supposed to find material when it writes a company newsletter with the internal-comms skill?**

Five places are named in the company newsletter guide, which belongs to the internal-comms skill in Anthropic's anthropics/skills repository. Under its "Tools to use" heading, the guide asks Claude to try these if it has access to them:

- Slack
- Email
- Calendar
- Documents
- External press

The last item means references to articles or press that the company received over the past week, which the guide says "could be really cool too." The instruction is conditional: Claude is asked to try these tools when it has access, and the guide gives separate directions for the case where it does not.